**Am I right that running an AIA with the ai-governance-legal plugin gives me more than just the assessment write-up?**

That is right. The `aia-generation` skill in Anthropic's claude-for-legal repository specifies three things as its output. The first is the AI impact assessment (AIA) document itself. The second is a conditions list, which goes with the skill's recommendation with conditions. The third is a set of handoff flags, covering a privacy PIA (the assessment that asks whether personal data is handled lawfully) and vendor review if one is needed. Under the plugin's README, all of it is a draft for attorney review.